# Four mistaken beliefs about OpenTelemetry in the Anthropic Ruby SDK

Developers new to tracing Claude API calls from Ruby can guess wrong about shapes and placement. Each belief below is followed by a correction. A span is OpenTelemetry's record of a single operation.

**"Tracing settings exist only on the client."** They can be given in two places. `Anthropic::Client.new` takes `open_telemetry:` for everything that client does, and an individual call such as `client.messages.create` takes `request_options: {open_telemetry: {...}}` for that call alone.

**"`content_mode` is a top-level key with a string value."** The key is nested under `traces:`, and the value is written as a symbol:

```ruby
client = Anthropic::Client.new(open_telemetry: {traces: {content_mode: :content}})
```

**"The console exporter is what `add_span_processor` receives."** The exporter is first wrapped in a `SimpleSpanProcessor`, and the processor is the argument. With this block run before the first traced call, spans print to the console:

```ruby
OpenTelemetry::SDK.configure do |config|
  config.add_span_processor(
    OpenTelemetry::SDK::Trace::Export::SimpleSpanProcessor.new(
      OpenTelemetry::SDK::Trace::Export::ConsoleSpanExporter.new
    )
  )
end
```

**"A session event needs a special argument to sit under an application span."** Its position in the code does the work. Open a span with the application's tracer and make the SDK call within the block, using the beta-namespace method `client.beta.sessions.events.send_`, whose name ends in an underscore:

```ruby
tracer.in_span("summarize_issues") do
  # client.beta.sessions.events.send_ is called here
end
```

The `summarize_issues` span then contains the SDK span, which in turn contains the API span.